No adapter layer has to be written between an MCP (Model Context Protocol) server and Claude when the application is in Go and uses the SDK's beta tool runner, which runs the Claude API tool loop automatically. Mapping tool schemas on the way in and tool results on the way out is already done by Anthropic's Go SDK, and doing it by hand is discouraged. The work is handled by the SDK's `mcp` package, which is fetched first with `go get` and then imported by this path:

```go
import "github.com/anthropics/anthropic-sdk-go/v2/mcp"
```